An embedded-systems programmer moving to desktop work has to decide how much sound to hand over at once when streaming announcements into a Windows video session. For the Zoom Video SDK's `IZoomVideoSDKAudioSender::send()`, the method a virtual microphone uses to deliver PCM audio, the Zoom plugin's "Send Raw Audio" example in anthropics/knowledge-work-plugins says to send 20 ms chunks.

At the required 32000 Hz in mono, 20 ms is 640 samples. Each sample is 16 bits, or two bytes, so a chunk is 1280 bytes. The example's send loop derives the size this way:

```cpp
const int SAMPLES_PER_CHUNK = 640;
const int BYTES_PER_CHUNK = SAMPLES_PER_CHUNK * sizeof(short);
```

It passes `BYTES_PER_CHUNK` as the `length` argument and paces the loop so that one chunk goes out per 20 ms interval.